**Q: `tokio::time::sleep` shows up in Claude Message Batch code for Rust. Does that call need any setup on my side?**

It needs one command. The pause relies on Tokio's `time` feature, so run `cargo add tokio --features time` in your project before writing the wait. After that, the polling loop for the Anthropic Rust SDK's Message Batches API looks like this:

```rust
while batch.processing_status != MessageBatchProcessingStatus::Ended {
    tokio::time::sleep(std::time::Duration::from_secs(60)).await;
    batch = batches.retrieve(&batch.id).await?;
}
```

The first line in the body waits 60 seconds, and the second refreshes the batch's status. `batches` is `client.messages().batches()`, and `batch` starts as the value returned by `batches.create(requests).await?`.